Seventeen models in one case and seven in the other: that is the gap a developer meets when asking Claude, through Microsoft Foundry, to summarize a conversation at a time the application selects. Hosting decides the number. The larger count of 17 belongs to Microsoft Foundry (hosted on Anthropic), while the smaller count of 7 belongs to Microsoft Foundry (hosted on Azure). The feature being counted is on-demand compaction, a Messages API beta enabled with the `compact-2026-09-04` header.